**Q: I was browsing Anthropic's skills repo on GitHub and found a file about company newsletters. What is it for?**

That file is `skills/internal-comms/examples/company-newsletter.md`, part of the internal-comms skill in the anthropics/skills repository. Skills are folders of instructions, scripts and resources that Claude loads dynamically to do better on specialized tasks. This particular guide gives Claude instructions for writing a company-wide newsletter update. The job it describes is to summarize a company's past week or month in the form of a newsletter that the entire company will read. The rest of the guide covers length, voice, where to gather material, how to group it into sections, what to prioritize and what to leave out.